**Q: We want an agent in our product, but nobody on the team wants to operate the agent loop ourselves. Does Anthropic offer something besides self-hosting the Claude Agent SDK?**

Look at Managed Agents. It is the option to consider when the agent loop doesn't have to run on your own infrastructure. Anthropic hosts that loop, and your application's job shrinks to sending events and receiving the results as a stream. You can do that through the client SDKs or directly over the REST API.

The Claude Agent SDK works the other way around: it spawns a `claude` CLI subprocess that you host, so the long-lived process and its local state are yours to run. If you have no need to own that part, Managed Agents takes it off your hands.